**Following a Managed Agents outcome from status to files**

In Claude Managed Agents (beta, header `managed-agents-2026-04-01`), an outcome is a task defined by a `user.define_outcome` event. The agent iterates on a deliverable while a separate grader scores each iteration against a rubric. A client needs to learn how grading went and then collect what the agent produced.

There are two ways to learn the status. A client that holds the session event stream open can watch for `span.outcome_evaluation_end` events, each of which reports the result of one grading pass. A client that checks in periodically can retrieve the session and read its `outcome_evaluations` list instead. The polling version in the Python SDK looks like this:

```python
session = client.beta.sessions.retrieve(session.id)
for ev in session.outcome_evaluations:
    print(f"{ev.outcome_id}: {ev.result}")  # outc_01a...: satisfied
```

Each entry pairs an outcome ID with its result, so a finished outcome prints a line such as `outc_01a...: satisfied`.

The deliverable itself is a file. The agent saves its work under `/mnt/session/outputs/`, a directory that does not exist on self-hosted sandboxes. After the session has gone idle, the client retrieves those files through the Files API by passing `scope_id=session.id`. Outcomes have no download channel of their own: this is the mechanism used for ordinary session outputs, with the same requirement that `files.list` carry the `managed-agents-2026-04-01` header in order to use `scope_id`. The SDK sets that header automatically on `client.beta.sessions.*` calls, and `files.list` is a Files API call, so check that the header is present there.